Member is the role for an established, active contributor on the Model Context Protocol (MCP) contributor ladder in SEP-2148 (created 2026-01-15). A Member receives GitHub organization membership and triage rights, and becomes eligible for Working Group or Interest Group leadership. The minimum timeline is 2-3 months of meaningful contributions. That period is a minimum and does not guarantee advancement, which is discretionary and may take longer.